When Anthropic personnel access covered data, a record of that access can be kept, and after this recording starts you have no way to switch it back off. Teams setting up the Enterprise Frontier Safeguards beta on Claude Platform on AWS should plan for that permanence. The feature is called Access Transparency. To learn where it is active across your workspaces and organizations, put the question to your Anthropic account team.